**Eligible twice, with one caveat**

Zero data retention and HIPAA readiness are two separate data handling statuses on Claude Platform, and standard calls that generate Claude responses qualify for both. The caveat sits on the zero data retention side: Covered Models are subject to restrictions there. No comparable note accompanies the HIPAA status. Model choice doesn't narrow access either, because these calls work with all Claude models. The interface with this profile is the Messages API, Anthropic's direct model prompting interface, whose applicable endpoint is `/v1/messages`.